The Office Hours interview with Spotify, titled "Asynchronous coding and the end of the IDE with Spotify," opens with two claims about the company. Its introduction states that 73% of pull requests at Spotify were AI-authored at the time of the interview. It also says that anyone with an idea could have a working prototype in an hour or two. The interview itself is between Boris Cherny of Anthropic and Niklas Gustavsson of Spotify.